**Briefing for supervising professors: review and safeguards in legal-clinic**

The legal-clinic plugin in Anthropic's anthropics/claude-for-legal repository includes `/legal-clinic:customize`, a skill for changing one item in the clinic profile with no need to redo the cold-start (initial setup) interview or hand-edit YAML. Professors normally run it, but students sometimes do, and the skill treats that case differently when safeguards are involved.

*Turning on formal review.* A clinic's supervision style is either informal or a formal review queue. According to the skill, moving from informal to formal makes `/supervisor-review-queue` active. Student output then lands in that queue for a supervisor's sign-off before it reaches the client.

*Protected safeguards.* The skill describes five safeguards as "load-bearing" and says they should not be removed:

- the "NOT final work product" framing on `/draft`
- plain-language standards on client-facing outputs
- "does NOT decide case acceptance" on `/client-intake`
- "NOT substantive advice" on `/client-letter`
- the scaffold-not-analysis framing on `/memo`

Its stated reason is that students ship work product. If the safeguards go, the risk rises that student work reaches a client without supervisor review.

*When someone asks to weaken one.* Claude is instructed to flag the degradation and confirm the trade-off with the person making the request. If that person is a student and not the professor, Claude is also told to suggest raising the matter with the supervisor first.